# Code review: storing compaction blocks from the Claude API beta Messages API

A `compaction` block summarizes earlier messages and replaces them. The pull request adds this Python helper, which prepares such a block (parsed JSON) for the next `POST /v1/messages` request:

```python
def keep(block):
    if block["content"] is None:
        raise ValueError("broken compaction")
    for change in block.get("tool_changes") or []:
        if change["type"] == "tool_addition" and change["tool"]["type"] == "tool_definition":
            change["tool"]["definition"]["description"] = "updated"
    return {"type": "compaction", "content": block["content"],
            "tool_changes": block.get("tool_changes")}
```

**Null content is legitimate.** A block without a `signature` has null `content` whenever no summary was produced. It can be resent as returned and the server will ignore it. Signed blocks, from the compact-2026-09-04 beta, never have null content.

**Two fields are dropped.** The rebuilt dictionary loses `encrypted_content`, the opaque metadata from prior compaction, and `signature`, which signs the summary. Both are to be returned verbatim.

**The definition is edited.** A `tool_definition` object's `definition` records the tool as it was sent, formatted like a `tools` entry minus `cache_control`. It must go back unchanged with the block.

**An absent `tool_changes` has consequences elsewhere.** Under compact-2026-09-04 the server omits the field, and never returns `[]`, in two cases: the summarized messages held no tool block, or the server did not record the changes. After the summary, the request's `tools` apply. If our application still needs the changes, it has to send them in a `role: "system"` message placed after the compaction block.

Requested revision:

```python
def keep(block):
    return block
```